The `meeting-sdk/linux` skill in the partner-built Zoom plugin for Claude links to Zoom's own materials for the Meeting SDK on Linux. Two sample repositories on GitHub are listed: `zoom/meetingsdk-linux-raw-recording-sample` for raw recording and `zoom/meetingsdk-headless-linux-sample` for headless bots. The skill also gives the official documentation at https://developers.zoom.us/docs/meeting-sdk/linux/ as a reference.